**Is skipping `injection_location` the cautious choice?**

*I leave optional fields out on the theory that defaults are conservative. Creating Claude Managed Agents environment-variable credentials through the API.*

Here, skipping it gives the widest setting. An API create request with no `injection_location` enables secret substitution in both the request headers and the body. Supplying the object changes the default: any field you leave out of it becomes `false`. This alone creates a header-only credential:

```json
"injection_location": {"header": true}
```

Two exceptions are worth knowing. Updates don't default missing fields to `false`; they merge each field individually. Credentials created in the Console start out header-only.